**Adjusting the token limit partway through a thread**

To give later replies a different token limit on a Claude API message thread (beta), change the field on the SDK helper. Go assigns it directly with `thread.Params.MaxTokens = ...`. The other SDKs change fields through a method: `thread.update(...)`, or `thread.Update(p => p with { ... })` in C#, `thread.update(b -> ...)` in Java and `$thread->update([...])` in PHP. No request results, and all following turns use the change. After the first response, `system` and `tools` changes are refused by the helper, and changes to fixed fields are rejected by the API.